# Questions and Answers: Vendor AI Training Under saas-msa-review

These answers reflect the positions of saas-msa-review, the skill that guides Claude's review of SaaS subscription agreements in the commercial-legal plugin of Anthropic's claude-for-legal repository.

**Should a customer let a SaaS vendor train on its data?**
Usually not, in the skill's view. When a contract explicitly grants use of Customer Data, Customer Content or Usage Data for AI training, model improvement or ML development, the purchasing side ends up subsidizing the vendor's product and may leak competitive information.

**Is the answer the same for a company selling SaaS?**
No. For the sales side, the skill describes such a right as revenue if the vendor gets it and reputation risk if the vendor abuses it.

**The vendor says it trains only on anonymized data. Is that enough?**
Not without a definition, which the skill considers weak. The reviewer asks whether the anonymization meets GDPR Recital 26, HIPAA Safe Harbor or some other named standard, and whether it can be reversed.

**Why does it matter who else the vendor serves?**
If the vendor's customers include competitors, training on the company's data could carry competitive intelligence into outputs those competitors see. The skill calls this competitive contamination and asks whether the vendor commits to competitive isolation.

**Does an opt-out solve the problem?**
That depends on its scope and durability. Three questions apply: whether it covers every AI use or only some, whether it survives renewals and updates to the terms of service, and whether it operates per-user or per-org. The skill observes that many vendors train by default and tuck the opt-out into an admin console, so the review checks whether the contract states the default explicitly.